**Q: My legal-builder-hub settings are still in the old plugin cache folder. I assume I have to redo the whole interview?**

Not if the old file was fully filled in. The cold-start interview in legal-builder-hub, a plugin in Anthropic's anthropics/claude-for-legal repository, migrates old configuration. It looks for a populated CLAUDE.md, meaning one with no `[PLACEHOLDER]` markers, at the old cache path:

```
~/.claude/plugins/cache/claude-for-legal/legal-builder-hub/*/CLAUDE.md
```

When such a file exists there but not at the config path, the skill tells Claude to copy it to the config path and tell you what was migrated. The config path is:

```
~/.claude/plugins/config/claude-for-legal/legal-builder-hub/CLAUDE.md
```